**Scope table in a hillclimb plan: what goes in it?**

*Short question. The `/claude-api hillclimb` plan for my Claude app includes a "scope table". Format? Purpose?*

It has two columns, headed "will change" and "won't touch." The table is part of the plan you approve before the hill-climbing loop (run the eval, change the app, rerun) edits anything, and it lists files and knobs so that one glance tells you exactly what is in play. An illustration, with entries that would come from your own scoping answers:

| will change | won't touch |
|---|---|
| system prompt | `eval/grade.mjs` |
| tool descriptions | `eval/run-eval.mjs` |
| `effort` | |

If something you care about sits in the wrong column, raise it before giving your yes.